Does a treatment work similarly in participants under 65 and those 65 or older, in men and women, across race/ethnicity categories, or at different baseline severity? Disease-specific splits raise the same question, for example biomarker positive vs negative, early vs advanced stage, or prior treatment yes vs no. Checking such pre-specified groups can generate hypotheses but does not confirm them. This is the stated purpose of Section 9.4.7, Sub-Group Analyses, in the Step 4 reference of the clinical-trial-protocol skill in Anthropic's anthropics/healthcare repository.